Priya manages developer laptops at a logistics firm. She wants each machine's Claude Code rules to depend on the state of the device, and she has written a small program that prints the right rules. Now she needs Claude Code to run it.

Claude Code's `policyHelper` managed setting runs an executable that computes managed settings at startup. Its `path` field, `policyHelper.path`, names that executable. The field has no default, so Priya must supply it whenever she sets `policyHelper`. She adds this to `managed-settings.json`:

```json
{
  "policyHelper": {
    "path": "/usr/local/bin/claude-policy"
  }
}
```

The value has to be an object with `path` inside. A bare path string counts as an invalid `policyHelper` value, and Claude Code then starts without running any helper. The helper also doesn't run when server-managed settings deliver the policy at launch.